**Controlling local, SSH and WSL sessions in Claude Desktop**

To disable local Code sessions in Claude Desktop, use the boolean `disableDesktopLocalSessions`. SSH connections go in `sshConfigs`, a Beta `object[]`. Both sit under `codeSurface` in JSON. Blocking WSL (Windows Subsystem for Linux) sessions takes the boolean `disableWslSessions`, which works only from an MDM (device management) profile, and Claude Code's corporate launcher is controlled by the boolean `claudeCodeProcessWrapperEnabled`. Those two belong under `workspace`.

```json
{
  "codeSurface": { "disableDesktopLocalSessions": true },
  "workspace": { "claudeCodeProcessWrapperEnabled": true }
}
```

Release v4.23118.0 of 2026-11-05 first listed the four keys in the configuration reference, and versions before it were already reading them.